**Q: We've shipped a few agents, and our system prompt keeps ballooning. Did Vapi hit this with Composer, and what did they change?**

Vapi ran into it with the first version of Composer, its Claude-powered agent for building voice agents. Dev Seth, Manager, Product Engineering, described that version as "a single giant system prompt with tools bolted on." He said the prompt consumed more than 50 percent of the context window before a single user message came in. The team replaced the design with a modular architecture made of a runtime router, a shared chat kernel and a pluggable UI shell. After the change, adding Composer to a new product surface took around 30 lines of frontend code, down from around 700.